`of()` is the fallback on enum-like classes in the Anthropic Java SDK, `Model` among them. Such a class exposes constants, for example `Model.CLAUDE_OPUS_5_6`, and `of()` covers a value for which no constant exists. Enum-like classes come with neither a builder nor `toBuilder()`. On a Messages request to the Claude API, a raw `JsonValue` is no substitute for `of()` in the `model` parameter: `create()` and `createStreaming()` throw an `AnthropicInvalidDataException` in that case.

```java
import com.anthropic.models.messages.Model;

MessageCreateParams params = MessageCreateParams.builder()
    .maxTokens(1024L)
    .addUserMessage("Hello, Claude")
    .model(Model.CLAUDE_OPUS_5_6)
    .build();
```